**Timescales of work with Claude at Mid-Ohio Food Collective, shortest to longest**

Anthropic's case study of Mid-Ohio Food Collective, the Ohio food bank that builds the FreshTrak software platform, attaches durations to many of its examples.

**Two and a half hours.** A business analyst spent several hours at a food bank in northeast Ohio and then talked with Claude in voice mode for his drive home, which lasted this long. The account comes from Mark Mollenkopf, Director of Software Engineering, who counts voice mode among his team's "game-changing" uses of Claude. Mollenkopf uses it himself to weigh infrastructure, architecture and pipeline options, while the analysts use it to convert what they see in the field into prototypes.

**A single working session.** In Houston, the Food Collective mapped the local food bank's whole neighbor-services model against FreshTrak. That food bank serves roughly 1,600 partner agencies across 18 counties.

**One weekend.** The analyst had a working prototype to send to Mollenkopf by Monday morning.

**Days, for a prototype to ship.** Staff outside engineering prototype with Claude independently and hand working ideas to engineers. The Director of Research and Nutrition built a feature that takes photographs of a person's refrigerator and pantry and returns healthy recipes that use what is already there. Engineering needed only days to bring it to production.

**Days, down from months, for a new state.** Adapting FreshTrak to a state's rules once required months of hand work. The shorter cycle is the reason that onboarding and training time dropped by half after the team started building with Claude. FreshTrak served 22 food banks at the time of the case study, with several more onboarding.

**Ninety days.** The Houston session ended with a 90-day build plan.